**Disconnecting a workspace from Claude Tag: effect on channels and billing**

Disconnecting a Slack workspace from Claude Tag, done with **Disconnect** in the **Connected workspaces** list, ends the pairing that let `@Claude` run there. Claude stops responding in the workspace's channels immediately, and the Claude organization is no longer billed for Claude usage in that workspace. The action also deletes the workspace's Claude data, which can't be undone.